**There are two URL fields on my Claude OpenTelemetry destination. Which one wins, and can the second point at a different server?**

**Traces endpoint URL** wins when it's set, and it can't point at a different host. By default, the Claude API sends traces to the **OTLP endpoint URL** plus `/v1/traces`. The optional **Traces endpoint URL**, under **Advanced** in the **Traces** section of the Claude Console form, is for platforms that receive traces at some other URL. Enter the full URL, on the same host as the OTLP endpoint URL:

```
OTLP endpoint URL:   https://gateway.example.com/otlp
Traces endpoint URL: https://gateway.example.com/custom/traces
```

If your platform uses the standard path, leave the field blank.